**Push-based and pull-based ticket integration with Claude**

Push-based and pull-based integration are the two ways to connect Claude to a support ticket system, according to a reference answer in the evaluation set of the Claude Cookbook's Retrieval Augmented Generation guide (published July 2, 2024). The push-based approach uses webhooks and is more scalable, but it requires a public endpoint, which has security implications. The pull-based approach is easier to implement, and its drawback is that it makes unnecessary calls to the ticket system.